A log engineer named Sofia wants to replay two weeks of Claude for Government admin events in the order they happened. Her test calls return 100 records at a time with the newest on top, so she reverses each batch in her own code.

Two parameters of the Claude for Government Compliance API, the read-only audit event endpoint, remove that step. `limit` sets the maximum events per page, from 1 to 5000, and defaults to 100. `order` is `desc` for newest first, the default, or `asc` for oldest first.

```http
GET https://<claude-for-government-host>/gateway-api/v1/compliance/activities?since=<start-time>&order=asc&limit=5000
x-api-key: <your-compliance-api-key>
```

Sofia sends the same `order` value with every page, because the paging cursor `after_id` continues in that order and `before_id` goes back the other way.